A customer's finance team asks a vendor what they will be charged once the vendor's product bills Claude API usage to them. The vendor can answer that the charge comes from Anthropic, lands on the customer's Claude organization instead of the vendor's, and uses the customer's own rates. For the details of how customers are charged, the document to read is https://www.anthropic.com/legal/linked-billing-terms, the Linked Billing Beta Terms, which cover the beta feature named Linked billing.